`isLocalDevMcpEnabled` ("Allow local MCP servers") is a boolean key of Claude Desktop on 3P (third-party deployments) that defaults to `true` and has existed since 1.2581.0. It lets users run local (stdio) MCP servers, which start from a local command, that were added in Developer settings. Turning it off also stops most plugins' local MCP servers. Claude Code managed settings usually win without `parentSettingsBehavior: merge`.